**Getting the Marketplace endpoint URL right for Rivet webhooks**

For Zoom webhooks to arrive at a Rivet module's handlers, the endpoint URL registered in the Marketplace has to target that module's port and carry this suffix:

```
/zoom/events
```

A wrong port and a missing suffix are both on the checklist for the case where `client.start()` completes without trouble yet no event callback ever fires. These checks appear under "Webhooks never reach handlers" in "Rivet Common Issues", the troubleshooting guide of the `rivet-sdk` skill in the partner-built Zoom plugin for Claude.